Lucia, a real estate agent, has a BiggerPockets membership but has never upgraded it. A client wants quick numbers on a rental, and she wonders how to link the service to Claude and whether her account will do everything she needs.

Connecting the BiggerPockets plugin for Claude takes a sign-in with her BiggerPockets account. What she can then do depends on her membership:

- Content search of BiggerPockets forum discussions and blog articles works for all members.
- The deal calculators, such as buy-and-hold rental and mortgage payment, require BiggerPockets Pro or an active free Pro trial.

With her current account, Lucia can search the library right away. To run the rental numbers for her client, she needs either Pro or a free Pro trial that is still active.